The GitHub repository anthropics/claude-plugins-official is where installable plugins live, as stated in the skills README of anthropics/claude-code-playground. The playground is maintained by the Anthropic DevRel team and is not an official Anthropic product. Its `skills/` directory contains reusable skills the team uses itself that are not part of the official plugin marketplace, and its README refers readers to anthropics/claude-plugins-official for plugins they can install.